Tomasz builds internal tools for a logistics company, and his dashboard tracks many agent sessions at once. He wants a panel that shows what is mounted in whichever session the operator clicks on, and he is unsure how to tell the API which session he means. His first guess was a query filter.

List Session Resources, a beta Managed Agents endpoint of the Claude API, names the session in the URL path. It has exactly one path parameter, `session_id`, which is a string. Tomasz puts the clicked session's ID into that position:

```bash
curl https://api.anthropic.com/v1/sessions/$SESSION_ID/resources \
    -H 'anthropic-version: 2026-10-21' \
    -H 'anthropic-beta: managed-agents-2026-04-01' \
    -H "Authorization: Bearer $ANTHROPIC_API_KEY"
```

The query parameters, `limit` and `page`, control only paging. The session whose resources come back is the one given as `session_id`.